A freelance developer named Tomás is building a menu of canned tasks for a law-office assistant that talks to an MCP (Model Context Protocol) server. He hard-coded the task names in his Python client, and the menu goes stale whenever a colleague adds a new task on the server.

The tasks are MCP prompts, which are reusable message sets that the server defines, so the client can simply ask which ones exist. In a Python MCP client, a `list_prompts` method calls the session's own `list_prompts()` method and hands back the `prompts` field of the result:

```python
async def list_prompts(self) -> list[types.Prompt]:
    result = await self.session().list_prompts()
    return result.prompts
```

The method is asynchronous and its return type is `list[types.Prompt]`. Tomás can build his menu from that list, and it then reflects what the server offers.